**When a `wait` call must be answered promptly**

`wait` is the tool that a model such as `claude-opus-5-6` calls in an async tools conversation on the Claude Messages API when it has nothing to do until a result arrives. Normally the application leaves that call unanswered until the slow work finishes. An exception applies when the response stops with `tool_use` and includes a `server_tool_use` or `mcp_tool_use` block that lacks a result. Don't hold the wait call there. The API runs the pending server tool or MCP connector call only on the next request, so holding would postpone it.